SEC filings, earnings transcripts and market data are the three bodies of material behind one financial plugin in the Claude marketplace. From them it draws answers on public company financials, and those answers are citation-backed, meaning that references to the underlying material support them. The plugin that works this way is Kepler, which links a user's Kepler account to Claude.